Mei-Ling, a finance manager, has an earnings comparison due in the morning, regional numbers that arrive in mismatched formats and a second-half budget to update.

Anthropic's Claude product overview illustrates all three jobs with sample data, in demos labeled "Opus High." For comps, a table comparing a company with its peers, Claude pulls the earnings transcript and filing, extracts guidance and KPIs, compares to consensus and delivers a PowerPoint slide with the comps table in Excel behind it. For reconciliation, it merges regional exports, each in its own format, into one summary in Claude for Excel with variances flagged for review. For the budget, it rolls H2 numbers forward with a new headcount plan in Claude for Excel and flags every changed cell with notes. In that demo Claude first asks which of two headcount plans is the plan of record.